Who approved the risky step? Consider an agent that proposes deleting old build artifacts, ends its turn, and next receives a message with finished test output. No person said yes. The application wrote that message itself to pass along a slow tool's outcome, and it has the `user` role because `tool_result` blocks travel in `user` messages. On the Claude Messages API, this is the late-result message of async tools, sent after `end_turn`, and an application must never read it as the user's approval of a risky call.